**I've been reading about how Anthropic's small-business plugin handles content calendars, and I gather the email it drafts doesn't get sent or lined up anywhere, so I'd have to send it myself. Is that correct?**

That matches the worked example for the plugin's social-content-engine skill, found in Anthropic's knowledge-work-plugins repository. The calendar for the made-up HVAC company Okonkwo Mechanical includes one text-only email for Jul 11, about service-plan renewals. Claude drafts the copy but does not queue it, and it tells the owner, Ray, exactly that when handing over the staged material: "The email for Jul 11 is above. Paste it into your email tool when you're ready — I haven't queued it anywhere." Timing and sending stay with the owner, using whatever email tool he already has.